"The 4D Framework" lesson in Claude Academy's AI Fluency for Creative Work has a video and an exercise, and returning learners can treat them differently. Those who have already taken AI Fluency: Framework and Foundations will find the video familiar and are welcome to skim it. The exercise is new and specific to creative practice. It is recommended even when the video is skipped, because the next lessons build directly on it.